The Law Student plugin's `bar-prep-questions` skill, in Anthropic's claude-for-legal repository, lists criminal law and evidence among the common areas where bar-tested rules diverge. Criminal law splits among the common law, the Model Penal Code (MPC) and state codes; the skill's example is the CA Penal Code on murder degrees, felony murder scope and consent defenses. For evidence, it sets the Federal Rules of Evidence (FRE) against state rules and says the California Evidence Code diverges materially on hearsay exceptions, character, propensity in sex-offense cases and privileges.